**The first lines of a C# program that talks to Claude**

A minimal program built on the Anthropic SDK for C# begins with three `using` directives and then makes an object that can reach the Claude API. The directives bring in `System`, `Anthropic` and `Anthropic.Models.Messages`. The object needs nothing passed to its constructor in this starter setup, so `new()` is enough, and its type is `AnthropicClient`:

```csharp
using System;
using Anthropic;
using Anthropic.Models.Messages;

AnthropicClient client = new();
```